A release dashboard for a travel-booking agent shows which revision of its itinerary instructions is newest. After a teammate removed a beta header, that cell went blank, where it used to show a long number like `"1759178010641129"`.

The instructions are a custom Agent Skill, a versioned folder of instructions, scripts and resources handled by the Skills API on the Claude API. With the `skills-2025-10-02` header, the pointer to the newest version was `latest_version`, an epoch-microsecond string. Without the header, the field is `latest_version_id`, and it holds a version ID such as `"skver_01AbCdEfGhIjKlMnOpQrStUv"`.

The dashboard should read `latest_version_id` instead. It can also resolve the newest version in a single call with this request:

```
GET /v1/skills/{skill_id}/versions/latest
```